Entering a `wrkspc_...` ID is half of the job when a Claude Platform MCP tunnel (research preview) sits somewhere other than the organization's default workspace and is deployed by Helm with programmatic access. Because Tunnels API authorization depends on which workspaces the federation rule's service account belongs to, that account must also be made a member of the tunnel's workspace. The ID itself goes under `api.wif.workspaceId`:

```yaml
api:
  wif:
    workspaceId: "wrkspc_..."
```